Comparing AI models by a number works only if each one faces an identical test. That requires questions or problems that stay fixed (the tasks), correct results settled before any model runs (the answers), and the share of tasks solved correctly expressed as a percentage (the score). Claude Academy's AI Fluency for Scientists (beta) uses the word benchmark for a standard test made of these three parts.